The 12% and 15% rates for Etsy's Offsite Ads fee are explained by one skill in Product Pricing for Etsy, a plugin listed in the Claude marketplace. A seller who wonders why a fee on an order is so high, who asks about opting out, or who has a question about Offsite Ads fees is the intended user. Besides the rates, it shows the fee's effect on an order's profit. This skill is `offsite-ads-check`.